**When the API key and Console sign-in are unavailable**

If Claude Desktop makes the Claude API key, Console sign-in and the computer's own third-party setup unavailable after an organization member signs in, the organization's setting that blocks other accounts on a computer can explain it. Version 4.23118.0, released 2026-11-05, extended that setting to cover those options too. They stayed unavailable while the block was in effect.